**Q: I can't find the team scope for Zoom Scheduler. The "List team" endpoint must have a dedicated one with "team" in the name, right?**

It has none. In the Zoom plugin's granular OAuth scopes reference, found in Anthropic's knowledge-work-plugins repository, the Zoom Scheduler "List team" endpoint is not given a team-specific scope. It is listed with the two scopes that "Get schedules" also uses:

```
scheduler:read:get_schedule
scheduler:read:get_schedule:admin
```

Although the endpoint is a list operation, it is paired with the `get_schedule` scope and not with `scheduler:read:list_schedule`, which belongs to "List schedules". An app that already requests the scope for "Get schedules" is requesting the one listed for "List team".